**Build bot on Claude Platform on AWS: must manage workspaces, must not run inference. Policy?**

A single Allow statement with five workspace actions does it. Attach this IAM policy to the CI/CD role:

```json
{
  "Version": "2012-10-17",
  "Statement": [
    {
      "Effect": "Allow",
      "Action": [
        "aws-external-anthropic:CreateWorkspace",
        "aws-external-anthropic:GetWorkspace",
        "aws-external-anthropic:ListWorkspaces",
        "aws-external-anthropic:UpdateWorkspace",
        "aws-external-anthropic:ArchiveWorkspace"
      ],
      "Resource": "*"
    }
  ]
}
```

With it, the bot can create, read, list, update and archive workspaces. Inference actions such as `CreateInference` and `CreateBatchInference` are absent, so this policy gives the role no permission to call a model. Keep `Resource` as `"*"`: creating and listing workspaces are account-scoped operations, and a workspace ARN has no effect on them.